Midway through an analysis, a lab manager stops and asks Claude a harder question. More cells were dropped from one sample than he expected, and he wants to understand the method behind the filtering so that he can work out what happened.

The single-cell-rna-qc skill in Anthropic's bio-research plugin, which performs quality control (QC) on single-cell RNA-seq data, includes a reference file for this situation: `references/scverse_qc_guidelines.md`. It covers detailed QC methodology, parameter rationale and troubleshooting guidance. The skill tells Claude to load it in two cases: when users need a deeper understanding of the methodology, and when troubleshooting QC issues. The manager's question meets both conditions. Among other topics, the file explains each QC metric and when and how to adjust filtering parameters.